Users of the ToolUniverse integration for Claude have a different resource for each need. Bug reports and feature requests belong in GitHub Issues, and peer support is found in the Slack Community. Installation, usage and advanced features are explained in the ToolUniverse Documentation, whose quick start tutorial is built for a 5-minute setup. For discovering and executing tools live on the web, with 700+ scientific tools to explore, the platform is AIScientist.Tools.